A developer for a code-review bot has registered and validated his team's own encryption key on Claude Platform. He now searches the key-related methods for a way to link it to the bot's workspace.

With the Admin API, a customer-managed encryption key (CMEK) is attached by updating the workspace. The call takes the workspace ID, which starts with `wrkspc_`, and sets `external_key_id` to the external key ID, which starts with `ekey_`. In the Python SDK, with an `org:admin` access token:

```python
client = anthropic.Anthropic()

workspace = client.organization.workspaces.update(
    "<workspace-id>", external_key_id="ekey_<id>"
)

print(f"id: {workspace.id}")
print(f"external_key_id: {workspace.external_key_id}")
```

The response shows the attached key's ID in `external_key_id`, which lets him confirm that the intended key is in place. Attaching can't be undone, so both IDs deserve a second look before he runs it.